# Threads in iOS testing from Projects

A thread is the separate session in which Claude tests your iOS app when the request comes from Projects in Claude Code Desktop. Click the thread once it appears in the project's conversation. If the iOS Simulator pane, which shows the running app, isn't visible, open the **⋯** menu in the thread's header and select **iOS Simulator**. The pane is in public beta on macOS, and testing from a project relies on Remote Control and Claude Desktop v19.28495.0 or later.